The Convex plugin is the official Convex plugin for Claude Code. Convex itself makes it, and it has an entry in the Claude plugin marketplace on claude.com under the name "Convex". That entry names Convex in its "Made by" field and links to the plugin's source, so the code behind the plugin can be viewed from the listing.